Kwame, counsel at a fintech company, is deciding who should be told to keep records in a data dispute and how wide to cast the net. Naming everyone seems heavy; naming three people seems thin.

The `legal-hold` skill in the `litigation-legal` plugin of Anthropic's anthropics/claude-for-legal repository tags both choices `[SME VERIFY]`, marking them for expert checking. On scope, it says too broad is an operational burden and too narrow is a spoliation risk, meaning exposure over lost evidence. On custodians, the named people likely to hold responsive material, it says the list is the difference between defensible preservation and a gap argument.

Suggestions come from `internal_owners` in the matter's `matter.md` and from common roles: business lead, HR partner if employment, CISO if data. The CISO suggestion fits Kwame's matter. The legal hold notice is drafted to each custodian from the house template if one is configured, otherwise from the skill's default template.